Fatima is building a Windows program that generates its own sound, pictures and shared-screen content, and she needs to find the objects that push that raw media out to the other participants.

In the Zoom Video SDK for Windows these are the sender classes, and the Windows API reference in the partner-built Zoom plugin (anthropics/knowledge-work-plugins) lists five of them. Three send raw data, one for each kind of media: `IZoomVideoSDKAudioSender` for audio, `IZoomVideoSDKVideoSender` for video and `IZoomVideoSDKShareSender` for share. Two more concern the audio that goes with sharing: `IZoomVideoSDKShareAudioSender` is the share audio sender, and `IZoomVideoSDKShareAudioSource` is the share audio source.

Fatima should note that the reference files `IZoomVideoSDKShareAudioSource` with the senders even though it is a source. The other injection sources, such as `IZoomVideoSDKVideoSource` and `IZoomVideoSDKShareSource`, appear in a separate group of virtual devices.